Expecting hour-long credentials, the builder of a hiking-trail condition reporter notices that the Claude API tokens for his new service are capped at ten minutes. He accepted every suggested value while setting up keyless access in the Claude Console.

The cap comes from the **Connect workload** wizard for Workload Identity Federation. The federation rule it creates, which maps an identity provider's JWTs to a service account, starts from two prefilled values:

```
oauth_scope=workspace:developer
token_lifetime_seconds=600
```

The 3,600-second figure he remembered is the API default, and it applies when a request omits `token_lifetime_seconds`. Both wizard values can be adjusted when a workload needs a different lifetime or scope. A rule's lifetime may be set from 60 to 86,400 seconds, and the `workspace:developer` scope grants the same access as a workspace API key.